A product manager at a kitchen-appliance company has a new heating feature nearly ready and wants someone to tell her it is safe to ship without running into anyone's patents. Her in-house lawyer runs the fto-triage skill, part of the ip-legal (IP Counsel) plugin in Anthropic's claude-for-legal GitHub repository.

The skill cannot give her the yes she wants. It performs freedom-to-operate (FTO) triage, which it defines as "a structured first look at potentially blocking patents, not an FTO opinion." Its instructions tell Claude never to conclude that a product is clear to launch. Where Claude is uncertain about a patent, it flags the issue and patent counsel decides. The lawyer gets a list of plausible patents and open questions to take forward, and the launch decision waits on a formal FTO study and counsel's judgment.